The Zoom plugin's Unity troubleshooting guide, "Unity Common Issues", gives two steps under the heading "Platform build permission problems". For a Zoom Video SDK Unity app, it says first to confirm the microphone and camera permissions in the build settings of the target platform. It then says to re-test on clean devices with fresh permission prompts. The guide is part of the Video SDK skill of the Zoom plugin, a Claude plugin in the `partner-built/zoom-plugin` directory of Anthropic's `knowledge-work-plugins` GitHub repository.